**Case study in timestamps: which reload line counts on a Docker Compose MCP tunnel?**

Suppose a Claude Enterprise MCP tunnel runs on Docker Compose with a first host and one added host. Its certificate authority (CA) was lost, setup ran at 14:20 and added a new CA, and the operator is switching to it. The OpenSSL 3 `openssl verify` check on the first host has printed `OK`.

From the deployment directory, the operator reads the proxy's log:

```bash
docker compose logs --since 1h mcp-proxy
```

The output contains `TLS certificate reloaded` at 13:50. That entry falls inside the one-hour window but predates setup, so it doesn't count. On a rerun, the same message appears with the time 14:21, which qualifies. Had no such line shown up after 2 minutes, the proxy and tunnel client containers would have been created again.

The reload covers the first host. The operator next copies the new certificate to the added host, a step required for every added host an install has.

One of three required checks is now complete. The second is the fingerprint: the operator prints it, and an Owner (Owner or Primary Owner) confirms in claude.ai that it matches the CA setup added. The third is a tool call test through the tunnel. Revoking the old CA comes after these, at the end.

With the test passed, the operator follows "Revoke an unused certificate". That procedure builds a list of the CAs in use, where an added host uses its first host's CA, and the Owner compares it with **Certificates**. The old CA is missing from the list, so the Owner revokes it. Revoking a CA that an install still uses makes that install's requests fail immediately.